A market research product investigates a dozen competitors per report. Its developer would like one lead agent to hand each competitor to a helper, run the helpers side by side, and keep in touch with them as they work. He is choosing between Claude Opus 4.8 and Claude Fable 5 for the lead role.

Claude Fable 5 fits the coordinating seat. Compared with Claude Opus 4.8, it is significantly more dependable at dispatching and sustaining parallel subagents, the helper agents to which a lead agent delegates parts of a task. It also reliably manages ongoing communication with long-running subagents and with peer agents working alongside it. The developer can run the lead agent on Claude Fable 5, have it dispatch one subagent per competitor in parallel, and let it maintain the exchange with each through a long investigation.